A sports-statistics site submits match recaps for bulk writing and stores a record of each job. Its database insert crashes straight after submission because the "finished at" and "download link" columns are empty.

Empty values are normal for a new Message Batch, the object that the Message Batches API returns on creation. Processing is asynchronous, so the first response includes fields like these:

```json
{
  "id": "msgbatch_01HkcTjaV5uDC8jWR4ZsDV8d",
  "type": "message_batch",
  "processing_status": "in_progress",
  "ended_at": null,
  "created_at": "2024-09-24T18:37:24.100435Z",
  "expires_at": "2024-09-25T18:37:24.100435Z",
  "cancel_initiated_at": null,
  "results_url": null
}
```

Columns for `ended_at`, `cancel_initiated_at` and `results_url` need to accept nulls. The `id`, `created_at` and `expires_at` values can be saved immediately; here the two timestamps are 24 hours apart. The site uses the `id` to poll until `processing_status` changes to `ended`.